**Can I trial new Bundle instructions in a single Slack channel before the others get them?**

*Our "Support tools" Bundle is attached to five channels, and I'd like a staged rollout of the wording.*

Updating that Bundle won't give you a staged rollout. A Claude Tag Bundle, a named set of access with optional instructions for Claude, holds one instruction text. Every channel and workspace where the Bundle is attached shares it, so an edit applies to all five channels.

Timing depends on sessions instead: only sessions that start after the update get the new text. To give instructions to just one channel or workspace, change its Claude Tag settings instead of the Bundle. The Claude Tag API is in beta and is limited to Claude Enterprise organizations.